The console metrics exporter, selected in Claude Code with `OTEL_METRICS_EXPORTER=console`, prints telemetry metrics to the console. Kashyap Coimbatore Murali's Claude Code ROI guide treats it as a debugging aid only: "Console output is just debugging". For actual measurement of return on investment, the guide says Prometheus is needed, because it gives dashboards, historical data and executive-ready visualizations.